A curve that a user can play around with, offered in answer to a question about how compound interest works, is one case Anthropic gave on March 12, 2026. Another is a clickable periodic table, where clicking around reveals more details. Anthropic used both to show the beta feature in which Claude creates interactive charts, diagrams and visualizations in-line in chat.